**MCP "prompts": just whatever the user types into chat?**

No. In the Model Context Protocol (MCP), prompts are one of the three building blocks a server provides, alongside tools and resources. A prompt is a pre-built instruction template that tells the model to work with specific tools and resources. Examples would be "Plan a vacation", "Summarize my meetings", or "Draft an email".

The user's connection to prompts is control: prompts are the user-controlled building block, while the model controls tools and the application controls resources. The template itself comes ready-made from the MCP server.